**File downloads through the API: logged?**

*Uploads and deletes too?*

All three are logged in the Compliance API activity feed, which you read with `GET /v1/compliance/activities`. Each activity type corresponds to one file endpoint of the Claude API:

- An upload through `POST /v1/files` produces `platform_file_uploaded`.
- A content download through `GET /v1/files/{file_id}/content` produces `platform_file_content_downloaded`.
- A deletion through `DELETE /v1/files/{file_id}` produces `platform_file_deleted`.

To retrieve only the downloads, filter on that type with the `activity_types[]` parameter:

```
GET /v1/compliance/activities?activity_types[]=platform_file_content_downloaded
```

Keep requesting pages until `has_more` comes back `false`, since a short page doesn't mean the list has ended.